# Four organizations, four routes into the Usage and Cost Analytics API

The beta Usage and Cost Analytics API exposes `/usage` and `/cost` endpoints, and the way in depends on how an organization is set up.

**A retailer on Claude Platform on AWS** uses that platform's base URL and authentication instead of an Admin API key. Its IAM policy grants `ListAccountUsage` and `ListAccountCost`.

**A studio on Claude Models on Google Cloud (Anthropic managed)** calls the organization-level base URL with Google Cloud credentials. It holds `usageAnalytics.list` for `/usage` and `costAnalytics.list` for `/cost`.

**A Claude Enterprise consultancy** can't use the legacy `/v1/organizations/usage_report/messages` or `/v1/organizations/cost_report`. If it called them before, its new totals can be higher, since the Analytics API counts products that the old usage report omitted, such as Cowork, text chats in Claude, and Claude Code in the terminal.

**A holding company with child organizations** creates a `read:analytics` key at the parent level. Rows sum across children unless it splits them, as this Python SDK call does:

```python
client = anthropic.Anthropic()

rows = client.beta.organization.analytics.cost.list(
    starting_at="2026-10-01T00:00:00Z",
    ending_at="2026-11-01T00:00:00Z",
    group_by=["organization_id"],
    limit=100,
)

for row in rows:
    print(f"{row.group.organization_id}: {row.cost.amount} cents")
```

That grouping and the `organization_ids[]` filter work only with a parent's key, and a listed ID that isn't a child matches nothing. The report covers the children linked at request time, including their usage before joining, and drops organizations that have left. Children with HIPAA readiness enabled are excluded without any sign in the response.